How can a quiz-generation service for teachers learn whether a new Claude model is better for it without disturbing classes mid-term? Its agent runs on Claude Managed Agents (beta), and the answer is a side-by-side trial before the update.

Start with the prompts. Use the new model's prompting guide to draft changes to the agent's system prompt, its skills and the messages that the client sends.

Next, make a copy of the agent. Give the copy the new model, the draft prompts, the chosen model settings (`effort`, `speed`, `inference_geo`) and the chosen advisor, which is a second model that an agent consults, if it has one.

Finally, run typical tasks, such as building a ten-question fractions quiz, on both agents. Compare three things: results, cost and latency. Only then update `model` on the original agent definition.